**Connector access for cloud scheduled tasks in Claude**

A scheduled task in Claude is recurring work that Claude runs on a schedule or on demand, available on the paid plans (Pro, Max, Ultra, Team, and Enterprise). When such a task runs in the cloud and was created from a conversation, it can use the connectors on your account, meaning the apps you have connected, such as Slack or Gmail. There is one exception: any tool you turned off in the conversation where you created the task is not available to that task.